**Questions and Answers on the Introhive Plugin for Claude**

*Where does Introhive appear, and how does it present itself?*

It appears as a plugin in the Claude marketplace on claude.com. The line under its name reads "Power your AI with firm-wide relationship intelligence." The product offered there is called the Introhive MCP Server, which links Claude to a firm's relationship network.

*What work does Introhive say Claude can do with the server?*

Four tasks are named. Claude can generate meeting briefs, surface cross-sell signals, pinpoint at-risk accounts and identify who knows a key prospect. Introhive says there is more beyond these four, and it places all of this work in a team's everyday workflow.

*What information stands behind those tasks?*

Introhive describes the server as powered by network paths, engagement trends and live relationship scores. Its marketplace text lists the three inputs together and does not assign a particular input to a particular task.

*What difference does Introhive claim this makes to an agent?*

The claim is a change in how agents respond. Introhive says they move beyond answering questions and begin responding as though they had been at the firm for years. It credits that change to the relationship scores, engagement trends and network paths.

*Whose statements are these?*

The tasks, the three inputs and the comparison to a long-serving member of the firm all come from Introhive's own listing in the Claude marketplace. They describe what Introhive says its MCP server enables.